**Do I need to add an HTTP library to my Python service to revoke a customer's Linked billing connection?**

No, `httpx2` comes with the Anthropic SDK. With Claude Platform OAuth (beta), you post the stored connection ID to the revoke endpoint along with your app's client ID and a client assertion, a JWT for your app's **Expected audience**. Here the JWT is read from the file that `CLIENT_ASSERTION_FILE` names:

```python
import os
from pathlib import Path

import httpx2

jwt = Path(os.environ["CLIENT_ASSERTION_FILE"]).read_text().strip()

response = httpx2.post(
    "https://auth.claude.com/v1/oauth/revoke",
    json={
        "connection_id": "ocon_01HV9Z",
        "client_id": "clid_01ABcDeFgHiJkLmNoPqRsTuV",
        "client_assertion_type": "urn:ietf:params:oauth:client-assertion-type:jwt-bearer",
        "client_assertion": jwt,
    },
    timeout=10,
)
if not response.is_success:
    raise RuntimeError(f"Revoke failed: {response.status_code} {response.text}")

ended = response.json()["revoked_connection_ids"]
print(ended)
```

Test `response.is_success` before parsing. `revoked_connection_ids` lists the connections that this request ended.